An insurance company's reporting tool lets analysts type a model name to see what it cost. Typos used to trigger an error banner. After a migration, a mistyped name shows an empty table, and analysts conclude that nobody used the model.

The banner relied on behavior of the legacy Claude Enterprise usage and cost reports, where an unrecognized `models[]` name returns a 400 error. The Usage and Cost Analytics API (beta) treats such a name differently: it matches nothing, and no error signals the mistake.

The tool now has to catch typos itself. One way is to call `GET /v1/organizations/analytics/cost` with `group_by[]=model` for the same date range and no model filter, then offer the names that come back as a drop-down list. Analysts then pick from exact strings instead of typing them.